Ahead of adding automatic retries for declined requests, the lead of a video game studio's dialogue tools lists the model IDs in each service's config and needs to know which ones qualify.

The feature is server-side fallback, a beta on the Claude Messages API that reruns a refused request on another model when the request has the `fallbacks` field and the `server-side-fallback-2026-07-01` beta. Ten models support it:

- Fable: `claude-fable-5-2`, `claude-fable-5-1`, `claude-fable-5`
- Mythos: `claude-mythos-5-2`, `claude-mythos-5-1`
- Opus: `claude-opus-5-6`, `claude-opus-5-5`, `claude-opus-5`
- Sonnet: `claude-sonnet-5-6`, `claude-sonnet-5-5`

The studio's quest writer on `claude-fable-5-1` and its bark generator on `claude-sonnet-5-5` both appear here and can use the feature. A service whose model is missing from the list uses client-side fallback instead, where the SDK performs the retry. Any fallback model that the studio names must be one that the requested model permits.